**Q: Want to test Claude Code with VoiceOver once. No config changes. How?**

Pass a flag when you launch it:

```bash
claude --ax-screen-reader
```

The `--ax-screen-reader` flag turns on screen reader mode for that one session. In this mode Claude Code prints plain, labeled lines in place of boxes, progress animations, and in-place redraws, so VoiceOver or NVDA can read them in order. The first line printed is `[Screen Reader Mode: on via flag]`, which confirms that it worked.

To go back, start Claude Code without the flag. If you later want the mode more often, use the `CLAUDE_AX_SCREEN_READER` environment variable or the `axScreenReader` setting.